Two backlog tickets sit in front of the lead engineer at a farm-equipment rental marketplace, who has a week to evaluate Claude Fable 5. One renames some database columns. The other redesigns the availability engine, a job that she never trusted to an earlier model. Habit says to begin with the small one.

The recommended starting point for Claude Fable 5 is the top of the difficulty range: a task harder than what she would assign to prior models. The model is particularly effective at end-to-end work that takes a person hours, days or weeks, and testing it only on simpler workloads tends to undersell its capability range. It also performs reliably on straightforward tasks such as the column rename.

She picks the availability engine, and has Claude Fable 5 scope it, ask clarifying questions and carry it out.